The museum's visitor-guide app was written against Microsoft's common chat abstraction for .NET, so every screen talks to one shared interface. Its developer wants Claude to answer questions about exhibits and to call the app's opening-hours lookup, and expects to spend a week writing an adapter class between that interface and the Claude API.

The official Anthropic SDK for C# already covers this. It supports integration with `IChatClient`, the chat interface from Microsoft.Extensions.AI. Function invocation is part of that support, so the opening-hours lookup does not force the app off the interface it already uses. The developer adopts the Anthropic C# SDK and reaches Claude through its `IChatClient` integration in place of a custom adapter. The same SDK also supports tool use directly through the Messages API, for code that does not go through Microsoft.Extensions.AI.